**The answer reads as if the background never arrived**

Rosa's event-planning server asks the connected app's model for a schedule and requests that the app attach context from other servers. The schedule comes back generic, no error appears, and Rosa is about to file a bug against the app.

Her request sets `includeContext` in Model Context Protocol (MCP) Sampling, the feature by which servers obtain model output through the client. A client may modify or ignore that field without telling the server. For example, a client could decide that honoring it in a particular request would require sharing sensitive information with the server, and constrain its response accordingly. The silence is therefore permitted, and Rosa's server cannot assume that context was attached.

The values `"thisServer"` and `"allServers"` are deprecated, and Sampling itself is deprecated as of protocol version `2026-07-28`. Existing implementations should migrate to LLM provider APIs; new ones should not adopt Sampling.